**Q: Beyond the statistics, what was Gumroad trying to do with Claude, and what changed at the company?**

The aim, as Anthropic's customer case study puts it, was to empower every team member to have a meaningful impact on Gumroad's product. Gumroad runs an e-commerce platform for digital creators, and its use of Claude reached past the engineers to staff such as customer support. The case study names three things Gumroad has seen with Claude: improved customer support, faster feature shipping, and the creation of a "just fix it" culture across the company. One visible form of that culture is a support team that proactively improves the platform in addition to answering queries.